Branch offices of a moving company keep creating Slack channels, and each time someone asks IT to switch Claude on. A workspace-level setting in Claude Tag (Claude in Slack, a beta API for Claude Enterprise organizations only) answers this. With Anthropic's Terraform provider, a data source turns Slack's ID into the workspace's `slws_` ID, and the resource uses it:

```hcl
data "anthropic_beta_claude_tag_slack_workspace" "main" {
  find_one_by = {
    slack_workspace_id = "T01ABCD2EFG"
  }
}

resource "anthropic_beta_claude_tag_slack_workspace" "main" {
  id = data.anthropic_beta_claude_tag_slack_workspace.main.id

  settings = {
    enabled = true
  }
}
```

Claude is then on in every channel that doesn't set its own value. The first apply irreversibly clears stored workspace settings that aren't listed, so IT should add any that it wants to keep or import the workspace. If the workspace is newly connected, the Claude Tag spend limit should be checked before Claude is turned on.